# Troubleshooting: Claude Code's Bash commands lose variables or miss my Python environment

**Symptom.** Claude runs `export APP_ENV=test` with the Bash tool, and the following command sees no `APP_ENV`. Or the tests run without the virtualenv or conda environment you intended.

**Cause.** The Bash tool, which Claude uses for shell work such as builds, tests, and `git` commands, does not keep one shell process across separate commands. Only the working directory and the setup from your shell startup file can carry from one command to the next. A variable that one command sets with `export` is therefore unavailable to the command after it.

**Fix for Python environments.** Activate the virtualenv or conda environment first, then launch Claude Code.

```bash
source .venv/bin/activate
# now start Claude Code from this shell
```

**Fix for environment variables.** There are two ways to make variables persist across Bash commands:

- Point `CLAUDE_ENV_FILE` at a shell script before you launch Claude Code.
- Use a SessionStart hook to populate that file dynamically.

```bash
echo 'export APP_ENV=test' > ~/project-env.sh
export CLAUDE_ENV_FILE=~/project-env.sh
# now start Claude Code from this shell
```

**Why aliases keep working when exports don't.** Aliases, functions, and shell options arrive by another route. Claude Code captures them by sourcing `~/.zshrc` or `~/.bashrc`, depending on your shell, and Bash commands use what was captured. That sourcing happens in a non-interactive shell, which is worth remembering if an alias you expect is missing.